# Anatomy of a cited PDF answer in the Claude API

When a request to the Claude API includes a PDF document block with citations enabled, the answer is divided into a sequence of text content blocks. The Citations notebook in the Claude Cookbook, which uses `claude-sonnet-5-5`, asks about Amazon's 2023 revenue and supplies the shareholder letter as the document. The last two blocks of its response look like this:

```json
{
  "type": "text",
  "text": ".\n\nBreaking this down by segment:\n"
},
{
  "type": "text",
  "text": "\n- North America revenue increased 12% YoY from $316B to $353B\n- International revenue grew 11% YoY from $118B to $131B  \n- AWS revenue increased 13% YoY from $80B to $91B",
  "citations": [
    {
      "type": "page_location",
      "cited_text": "By segment, North\r\nAmerica revenue increased 12% YoY from $316B to $353B, International revenue grew 11% YoY from\r\n$118B to $131B, and AWS revenue increased 13% YoY from $80B to $91B.\r\n",
      "document_title": "Amazon 2023 Shareholder Letter",
      "start_page_number": 1,
      "end_page_number": 2
    }
  ]
}
```

The first block is transitional text, so it has no `citations` array. Only the second block, which makes claims backed by the letter, has one.

Two wordings sit side by side in the second block. The `text` field is written by Claude, which turned the segment figures into three bullet points. The `cited_text` field reproduces the letter's own sentence, line breaks included.

The type `page_location` marks a citation into a PDF. Alongside `cited_text`, it names the document through `document_title`, which is the title supplied on the document block, and locates the passage with `start_page_number` and `end_page_number`.

Page numbering begins at 1. The quoted sentence lies on page 1 alone, yet `end_page_number` is 2: in this example the end value points one past the last cited page. An interface that displayed "pages 1–2" for this citation would overstate the range.